**Q: I update Datadog monitors by sending only the changed fields in a PUT. Dashboards and notebooks work the same way, I assume?**

They don't. `PUT /api/v1/monitor/{id}` accepts a partial body, but `PUT /api/v1/dashboard/{id}` is a full replace, and `PUT /api/v1/notebooks/{id}` carries the same caveat. The datadog-api skill in Anthropic's claude-tag-plugins repository marks both in its endpoint reference and describes the pattern as "GET → mutate → PUT the whole doc."

For a dashboard, that means three steps:

1. Fetch the document with `GET /api/v1/dashboard/{id}`.
2. Change the parts you need in the returned JSON.
3. Send the entire document back with `PUT /api/v1/dashboard/{id}`.

A notebook follows the same steps against `/api/v1/notebooks/{id}`.